**How should I branch on an API key's workspace after migrating?**

*My code for Anthropic's Admin API says "null `workspace_id` means all workspaces." Reviewer flagged it.*

The reviewer is right. On API version `2023-06-01`, `workspace_id` is `null` both for an all-workspaces key and for a key in the Default Workspace, so that test mixes the two.

Version `2026-10-21` separates them through `scope`, which replaces `workspace_id` in list, retrieve and update responses. A workspace key has its workspace's real ID in `scope.workspace_id`, the Default Workspace included. An all-workspaces key looks like this, with no `workspace_id` inside:

```json
"scope": {"type": "organization"}
```

The old response field disappears without an error. The `workspace_id` filter on the API key list is unchanged.